Every time Dana's data team installs their analytics plugin for Claude Code, the tool server packaged inside it sits idle. Each analyst must open a menu and type in the server's settings before it will start, and Dana keeps a screenshot guide for that step.

Those settings can be supplied during installation. On September 29, 2026, Claude Code 2.1.285 added a `<server>.<key>=<value>` form to `claude plugin install --config`. It applies to an MCP server, a server that gives Claude tools, bundled in the plugin as an `.mcpb` file. The value given to `--config` names the server, then a dot, then the setting's key and its value:

```text
<server>.<key>=<value>
```

With the server's own settings set at install time, it starts without a visit to `/plugin` → Configure, so Dana can replace the screenshots with an install command.